# How to get a macOS microphone prompt for Claude Code voice dictation

Voice dictation lets you speak prompts into the Claude Code CLI. You turn it on with `/voice`, and it requires a claude.ai sign-in and a local microphone. On macOS, the microphone permission belongs to the terminal app that runs Claude Code. Normally you grant it under System Settings → Privacy & Security → Microphone, but if your terminal is absent from that list, no switch exists for you to turn on. Clear the terminal's permission state instead, so that macOS asks again the next time `/voice` runs.

**Step 1. Reset the permission for your terminal.** The command is `tccutil reset Microphone <bundle-id>`, where the bundle ID is the identifier of the terminal app. For the built-in Terminal:

```
tccutil reset Microphone com.apple.Terminal
```

For iTerm2:

```
tccutil reset Microphone com.googlecode.iterm2
```

Keep the bundle ID in the command. Without one, the reset revokes microphone access from every app on the Mac.

**Step 2. Quit the terminal and open it again.** Press Cmd+Q. Closing the windows is not enough, because macOS does not show a new permission prompt to a process that is already running.

**Step 3. Trigger the prompt.** Start Claude Code in the relaunched terminal and run:

```
/voice
```

Enabling dictation runs a microphone check. macOS then asks for microphone access, and you allow it.